**Moving the proxy to a new address**

A network renumbering project lands on Farid's desk. The machine that his Claude Code runners connect through will soon be reached at a different address, and he assumes that updating the runners' address setting is the whole job.

Claude Code's self-hosted Agent Proxy also needs a matching certificate. When the proxy's address changes, Farid repeats the setup procedure that points runners at the Agent Proxy, this time with a certificate that names the new address.

A renewed listener certificate comes with a new serving certificate authority (CA), because the CA script deletes the serving CA's key. On a VM, Farid sets `PROXY_SAN` in that script to the address runners connect to. He adds the new CA beside the old one on every runner before restarting the proxy with the new files.